`/usr/libexec/claude-desktop-ssh`, the folder from which Claude Desktop runs the preinstalled remote server and Claude Code on a Linux host during SSH remote sessions, must be on the machine's own disk or in a container's image. It must not be on a network share. Where SSH logins start in a container, install both files in that container's image.